Local sessions are one of the two ways Claude Cowork can run on Team and Enterprise plans, the other being sessions in the cloud. In a local session, Claude's work runs on the user's own computer, and code runs in an isolated virtual machine. Cloud sessions run tasks on Anthropic's infrastructure instead.